Two colleagues at a retail company have split a Zoom chat project. Priya will automate daily sales reports posted under a manager's name, and Tomas will build a bot that answers staff questions. Both have chosen their approach and want to know what to do first.

The API Selection Guide in the team-chat skill of the partner-built Zoom plugin (anthropics/knowledge-work-plugins) gives each a three-step path. Priya is using the Team Chat API, which sends messages as an authenticated user. She follows Environment Setup to get credentials, implements the OAuth flow, and then sends her first message.

Tomas is using the Chatbot API, which sends messages as a bot. His Environment Setup step gets credentials that include the Bot JID. He then builds his first bot and reads Webhook Architecture to understand webhook events, since bots handle user interactions through webhooks. The guide links these topics as `environment-setup.md` and `webhooks.md`.